An engineering operations lead supports sixty developers who use Claude Code. She has been asking each of them for screenshots to find out whose sessions reuse earlier context and whose keep rebuilding it.

Claude Code's OpenTelemetry exporter fits this need, because it gives visibility into prompt caching across an organization. It reports cache read tokens and cache creation tokens per user and per session. Cache read tokens were served from the cache and are billed below the standard input rate, while cache creation tokens were written to it and are billed at the cache write rate.

With those figures she can spot sessions with a low ratio of reads to creation. The `/usage` command, by comparison, gives a summary for a single session.